**Q: Long-running Python agent on Claude dies after its third unparseable tool input, even though they were hours apart. Where did my retry cap go wrong?**

The counter is probably never reset. The cap is meant for consecutive failures of a single turn, so zero it after every successful `get_final_message()`:

```python
json_retries = 0
while True:
    try:
        with client.messages.stream(
            model="claude-opus-5-6", max_tokens=64000,
            tools=tools, messages=messages,
        ) as stream:
            for event in stream:
                ...
            response = stream.get_final_message()
        json_retries = 0  # reset on success
    except ValueError:
        json_retries += 1
        if json_retries > 2:
            raise
        continue
    ...  # handle response
```

The Anthropic Python SDK raises `ValueError` from the stream when eagerly streamed tool JSON (`"eager_input_streaming": True`) cannot be parsed at all. With this code a turn is re-sent twice, and the third failure in a row is raised. API errors are not `ValueError`, so this handler does not catch them and they propagate to the caller.